**Our team writes C# and TypeScript. Do we have to hand-roll HTTP calls to Claude, or is there a library?**

You don't have to write raw requests. Anthropic provides client SDKs, which are client libraries for calling the Claude API from your own code. The Client SDKs reference documentation covers Python, TypeScript, C# and other languages, so both of your languages are included. The Claude API quickstart also has SDK examples in Java, PHP, Ruby and Rust. As one illustration, a Ruby project installs the SDK like this:

```bash
bundle init
bundle add anthropic
```

cURL and the `ant` CLI remain options if you want to send a request from a terminal without writing a program.